**Keeping a third-party deployment on Code only**

A third-party (3P) deployment of Claude Desktop that has only Code on gets Unified Claude turned on unless an administrator sets a value. The switch time depends on the version: 12:00 PM PT on November 10 for 4.4212.0 through 4.23118.1, and 12:00 PM PT on December 17, 2026 for v5.1231.0, which moved the date in its 2026-11-10 release. To remain Code-only, the administrator assigns `off` to `desktopHome` in whichever place supplies the settings.